The beta Admin API sign-out request for Claude Enterprise, `POST /v1/organizations/users/{user_id}/sign_out`, doesn't end API keys. They keep working, and that includes Admin API keys the signed-out person created. To stop an Enterprise Admin API key, delete it in the **Keys** section of the API settings page in claude.ai, found as **API** under **Organization settings** (https://claude.ai/admin-settings/api-access). When the key doesn't appear in that list, delete it on the API keys page of admin.claude.com (https://admin.claude.com/api-keys).